**How to Install, Create, Swap and Share a Claude Code Mod**

Mods are small TypeScript functions that change how Claude Code behaves and looks. They ship inside plugins and work in both the Claude Code CLI and the desktop app.

**Step 1: Check who wrote it.** Mods are not sandboxed. Each one runs with the same access to your machine that Claude Code has. Anthropic's advice is to install mods only from sources you trust, as you would with any code you put on your computer.

**Step 2: Install the plugin.** A mod is installed like any other plugin. Find a plugin that includes mods in the Claude directory, or run this command in the CLI:

```
/plugin
```

**Step 3: Create your own, if you want one.** You can write the mod yourself, or you can ask Claude Code to create it. Claude Code can write the TypeScript, install the mod, and hot reload it in the session you are already in.

**Step 4: Turn off or replace a built-in feature.** Some built-in features are delivered as mods, and `/diff` is one of them. Turn it off in `/plugin`, or replace it with your own version. When mods launched on October 1, 2026, Anthropic said it planned to move more built-in features to mods over time. The aim it gave was to let you reduce Claude Code to a small core and add back only the parts you want.

**Step 5: Share it.** Package the mod in a plugin and submit that plugin to the directory.